**Q: Claude won't commit my work on its own in the Eval-Driven Agent Development workshop, will it? And are there conventions for new `.ts` files?**

It is instructed not to. The workshop's CLAUDE.md in anthropics/cwc-workshops says in capitals, "DO NOT COMMIT ANYTHING UNLESS EXPLICITLY ASKED BY THE USER." A Git commit therefore needs a direct request from you.

Two conventions apply to TypeScript files. Exports must always be named, and `export default` is not to be used. Every `.ts` file also needs this license header at the top:

```
// Copyright 2026 Anthropic PBC
// SPDX-License-Identifier: Apache-2.0
```